**Q: My team is moving a long-running coding agent from Claude Platform on AWS to Claude Models on Google Cloud (Anthropic managed). Today the advisor sits in the agent's `multiagent` block. Will that setup carry over?**

Plan on reworking it. The `multiagent` setting is how Claude Managed Agents configures an advisor, and Managed Agents is not listed for the advisor tool on Claude Models on Google Cloud (Anthropic managed). The one API listed there is the Messages API, in beta.

On the Messages API, the advisor tool (which lets a faster executor model consult a higher-intelligence advisor model mid-generation) goes into the request's `tools` with type `advisor_20260301` and the advisor model. Advice then arrives as `advisor_tool_result` blocks in the response instead of thread events. The request also needs the beta header `advisor-tool-2026-03-01`.